**One thing at a time, every time**

Marguerite teaches a programming workshop and projects Claude Code onto a screen. Her students lose the thread when helpers work off to the side, so she wants each delegated task to finish before Claude moves on.

She can set the `CLAUDE_CODE_DISABLE_BACKGROUND_TASKS` environment variable to `1`. With that value, Claude waits for subagents, the specialized assistants it delegates tasks to, to finish before it continues.

The variable reaches further than subagents. Background commands are off too, and **Ctrl+B** no longer moves anything to the background. If Marguerite wanted to keep those abilities, she could instead turn fork mode off by setting `CLAUDE_CODE_FORK_SUBAGENT` to `0`. That route lets Claude wait when she asks, and **Ctrl+B** in the terminal still lets her keep working during the wait.